**Running the memory loop yourself in Go or Ruby**

Execute the operation, attach the outcome, resend the conversation: a Go or Ruby application performs that cycle in its own code whenever Claude's response finishes with a request such as `view /memories`. The request arrives as a `tool_use` block, and the outcome goes back as a `tool_result` block. Manual looping is needed because these two SDKs lack a helper for the Claude API memory tool. A PHP application instead writes a handler closure and passes it to the generic `BetaRunnableTool`.